**The Scandit SDK plugin in the Claude marketplace only handles barcode scanning, right?**

No, barcode scanning is one of three capture areas. According to its Claude marketplace listing, the Scandit SDK plugin's AI agent skills also cover ID capture and smart label capture. The listing names three kinds of help for those areas: product selection, documentation and implementation guides. In the listing's own words, the skills are for integrating the Scandit Data Capture SDK and offer "product selection, documentation, and implementation guides for barcode scanning, ID capture, and smart label capture." So a developer working on ID or smart label capture falls within the plugin's stated scope, as does one working on barcodes.